**Q: Which tax-related tools does Belvo MCP expose?**

The Belvo MCP connector in the Claude marketplace lists six fiscal tools, meaning the tools whose names begin with the `fiscal_` prefix:

```
fiscal_list_financial_statements
fiscal_list_invoices
fiscal_list_tax_compliance_status
fiscal_list_tax_retentions
fiscal_list_tax_returns
fiscal_list_tax_status
```

Four of the six have "tax" in the name, covering compliance status, retentions, returns and status. The remaining two refer to financial statements and invoices. Note that `fiscal_list_tax_status` and `fiscal_list_tax_compliance_status` are separate tools despite their similar names. All six are named as list operations, which is consistent with Belvo's statement that the connector reads data and never moves money or changes accounts.